**My organization already uses zero data retention with Claude. Would adding `cache_control` mean using a feature that isn't eligible for it?**

No. Prompt caching, which `cache_control` turns on in the Messages API, is eligible for zero data retention (ZDR), and that holds for both automatic caching and explicit breakpoints. One condition comes with it: restrictions apply to Covered Models, so find out whether your model is one before relying on the eligibility. The applicable endpoint for this data handling status is `/v1/messages`. Anthropic does not store the raw text of your prompts or Claude's responses unless a model's own data retention requirements apply, or where storage is needed to comply with law or combat misuse.